Kenji is drafting an onboarding page for new hires at a mobile app studio and wants a complete list of the moments in a Claude Code session where the team's scripts can be attached.

Those moments are hook events. Anthropic's December 11, 2025 article on configuring hooks lists eight of them, covering the session lifecycle from startup through tool execution to completion. PreToolUse fires before a tool executes, and PermissionRequest before a permission dialog appears. PostToolUse fires after a tool completes, and PreCompact before context compaction. SessionStart fires when a session begins or resumes. Stop fires when Claude finishes responding, SubagentStop when a subagent completes, and UserPromptSubmit when the user submits a prompt. Each fires at a specific moment, so the article says the right choice depends on what the developer wants to accomplish.